A figure of $25M ARR (annual recurring revenue), achieved in 4.5 months of commercial launch, headlines one of Anthropic's customer case studies. Alongside it, the study counts more than 2 million users who built applications with no coding knowledge and thousands of real businesses started through the product. The company behind these numbers is Emergent, which builds its coding agents with Claude and began selling commercially at the start of June.